An autonomous tool with access to a person's files, apps and connectors needs a baseline of protection, and in Claude Cowork that baseline is a set of confirmations. No deletion happens until Claude has asked the user. Sending and sharing also require a check-in, though that holds for the default permission mode specifically. Cowork users should treat these confirmations as the floor and add their own safeguards on top, such as a carefully chosen working folder, backups and precisely worded prompts.